Preview events reach only those stream connections that ask for them in the Claude Managed Agents beta, whether the connection covers the session or one thread. Nothing from these previews is written to the session's event history, so the stream is the only place to receive them. They are called event deltas, and the opt-in parameter is `event_deltas`. Its form differs by client:

| Client | Spelling |
| --- | --- |
| curl | `event_deltas[]` |
| CLI | `--event-delta` |
| Java, PHP | `eventDeltas` |
| C#, Go | `EventDeltas` |